The Anthropic TypeScript SDK offers the Claude Models API under the same method names as the Python SDK. `models.retrieve` fetches metadata for one model, and `models.list` goes through the models. Pagination also matches: iterating the result of `models.list` in TypeScript auto-paginates, just as it does in Python. The Models API itself supplies live data about each Claude model, such as its context window and feature support.